Alter Domus, an administrator of private markets funds, built two capabilities with Claude, according to Anthropic's customer case study. The first is DomusAI, an internal AI assistant that handles the questions people at the company ask. The second is a document processing engine, which handles the financial documents that arrive at the business.